Planning next quarter's member events, a trade association coordinator wants evidence about which part of an AI workshop owners value most and what they need once it ends.

The exit surveys from the Claude SMB Tour, Anthropic's free half-day workshops for small business owners, offer numbers. Across 635 exit surveys, the most-cited highlight was the guided build session, the hands-on portion in which owners used Claude Cowork to automate something real in their business. The most common request was for more of that session. Nearly two-thirds of attendees also asked for hands-on help implementing AI after the workshop. Lina Ochman, Anthropic's Head of U.S. SMB, published these results on September 10, 2026. They give the coordinator grounds to protect build time on the agenda and to plan for follow-up requests.